Priya opens a cloud session in Claude Code to work on her team's payments repository. She wants the session to keep fixing her pull request, but the switch for that can't be turned on.

The switch is the **Auto-fix** toggle, and PR Steward is the cause. PR Steward is the Claude feature that watches GitHub pull requests and pushes commits to their branches. In a repository where it works on your pull requests, the **Auto-fix** toggle on a cloud session is unavailable.

To use auto-fix in that repository, Priya has to turn PR Steward off for herself. For later pull requests, she sets her own PR Steward option to **Off**, which affects her pull requests in every repository. For a pull request that PR Steward is already watching, she also stops PR Steward on that pull request.